Does running code over search results put an extra item on the bill? Standard token costs apply, and the code execution calls themselves carry no additional charge, when those calls are the ones the Claude API makes to filter web search results. That covers the code Claude writes to keep only relevant content out of each search, the mechanism known as dynamic filtering in `web_search_20260209` and later versions of the web search tool.